**If Cox lets business staff build their own agents with Claude Code, how does it keep track of what they do, and which tool does it steer people toward?**

Cox Communications relies on guardrails and a gateway. Eric Pace, its Head of AI, said in Anthropic's June 25, 2026 Q&A that employees are given guardrails and told, "so long as you stay in this frame, happy hunting." According to Pace, Cox has visibility into everything they are doing because it proxies all the calls through its own gateway. On tool choice, his advice depends on comfort with an IDE (integrated development environment): "If you're comfortable in an IDE, use Claude Code; if not, Cowork will get you there." Cowork gives Claude access to local files so it can complete tasks autonomously for non-technical knowledge work.